A platform lead has just finished setting up Claude for her team's incident channel and wonders why none of the scheduled jobs have started. She expected the setup to switch them on.

In Anthropic's oncall-kit GitHub repository, a reference implementation that is not maintained, it never does. The recurring jobs live in `templates/routines.md`, a template of paste-ready standing work. Phase 4 of the oncall-setup skill (a skill is a markdown instruction file for one job) fills in the template with the team's channel names, cadences and bindings from `STACK.md`, the generated file that maps each capability, such as the pager or the log store, to the tool the channel has connected.

The last step is hers. A human pastes each routine into the channel, because the kit never installs standing work the channel didn't see. She opens the filled-in file and pastes the routines one at a time.